Scanned forms, schematics, UI screenshots, photos of labels, dense documents, diagrams and charts share one problem: the detail that matters can be tiny compared with the whole image. For any input of that kind, a developer can let Claude request a magnified crop of the region it needs to read. This approach is the zoom tool pattern from the Claude Cookbook, whose Python notebook uses charts only as a running example.